Two colleagues in a neuroscience lab have opposite complaints after merging single-cell studies. One still sees each study sitting in its own island on the plot. The other finds that cell types she knows are distinct have blended together. The troubleshooting table for scVI and scANVI, in the scvi-tools skill of Anthropic's bio-research plugin, covers both. It attributes batches not mixing to too few shared genes, so the first colleague should use more highly variable genes (HVGs) and check the gene overlap between datasets. The second problem is over-correction, which the table attributes to biological variation being removed. Its fix is to use scANVI with labels. scVI is the unsupervised integration model, while scANVI extends it with cell type labels for better biological preservation, and partial labels are acceptable.